**Q: I'd love to try the delete path of the claude-for-msft-365-install Mac scripts, but I'm nervous about wrecking my actual Office setup. Is there a safe way?**

There is. Every macOS script in the claude-for-msft-365-install plugin resolves Office paths from `$HOME`, so overriding that variable gives you a throwaway sandbox where the destructive `--apply` paths run without touching real Office data. The plugin's `verify` skill builds it by creating `wef` folders for Excel, Word and Powerpoint and planting dummy manifest files:

```bash
S=<scratchpad>/sandbox
for app in Excel Word Powerpoint; do
  mkdir -p "$S/Library/Containers/com.microsoft.$app/Data/Documents/wef"
done
printf '<x/>' > "$S/Library/Containers/com.microsoft.Excel/Data/Documents/wef/aaaaaaaa-1111-1111-1111-111111111111.manifest-a.xml"

HOME=$S ./scripts/clear-addin-cache.sh
```

The `HOME=$S` prefix on the last line points the script at the sandbox instead of your real home folder.